**`CLAUDE_CODE_DISABLE_MOUSE=1` and native selection over SSH**

Setting `CLAUDE_CODE_DISABLE_MOUSE=1` on the remote machine makes your terminal handle text selection for the whole Claude Code session, so you can copy over SSH without OSC 52, the escape sequence that some terminals don't act on. Another option is to hold the terminal's native-selection key as you drag and then use the usual copy shortcut, such as `Cmd+C`. That key is `Fn` in Terminal.app and `Option` in iTerm2.